**How Claude keeps its reasoning across a tool call**

After a tool result arrives, a thinking model such as Claude Opus 5.5 picks up the response it had already begun, and that requires the reasoning behind the call. On the Claude API, the reasoning reaches the model through the conversation that the application resends. A hand-written loop does this by including the previous assistant message exactly as received, with all its `thinking` and `redacted_thinking` blocks in the order they came. A developer who wants the blocks returned automatically can use the tool runner.